`tool_result` and `tool_decision`, two Claude Code OpenTelemetry events, drop identifying detail about Model Context Protocol (MCP) calls when `OTEL_LOG_TOOL_DETAILS` isn't set. Both omit argument content, and both redact `tool_name` to the literal `"mcp_tool"` for user-configured servers. `tool_result` keeps `mcp_server_scope`, and `tool_decision` keeps `tool_source`. One exception applies to Claude Desktop's in-process servers, in sessions Claude Desktop owns: there, both events also keep the `mcp_server_name`/`mcp_tool_name` pair inside `tool_parameters`.